**Surely a cron trigger always produces a session? Why does Managed Agents keep a separate list of "runs"?**

A trigger can fail before any session exists. In Claude Managed Agents (beta), a scheduled deployment tries to start a session at each scheduled time, and several things can block that attempt. Two examples are an `environment` resource that has been archived and session creation being rate-limited.

When that happens there is no session to inspect, so the platform writes a deployment run record for every attempt, successful or not. These records let you track successes and failures independent of the session lifecycle. Look at deployment runs to learn whether the schedule managed to start the work, and look at sessions to learn how the work itself went.